Whenever someone at Elena's architecture practice asks whether a sentence sounds right for the firm, the question goes to one of two founding partners. The rest of the answer is buried in assorted files. Drafts wait for days until a partner has time to read them.

The Brand Voice plugin's listing in the Claude marketplace calls this use case "Getting Brand Guidelines Out of People's Heads". It describes brand knowledge that lives with a few senior people and in scattered documents, rather than somewhere Claude can use it. The listing says Brand Voice pulls it all together into guidelines Claude can act on, so that institutional knowledge stops being a bottleneck. The plugin's `/generate-guidelines` command builds such guidelines from documents, transcripts, discovery reports, or any combination of them.